**We've built 14 specialists for direct delegation and 12 more for background workflow runs. That's 26 in total, and I recall a limit of 20. Are we over?**

You're within it. In Claude Managed Agents (beta), the limit applies to each `predefined_agents` list in the `multiagent` block: up to 20 unique agents under `subagents`, and up to another 20 under `workflows`. Your 14 and 12 each fit. The lists are separate, so an agent in one isn't added to the other.

The number counts unique agents listed, and running copies aren't part of it. The lead agent can call several copies of one subagent, and the bound on that is the session's thread limit.